**Tool search tool: Opus and Sonnet models**

Among Opus and Sonnet models, Claude Platform's tool search tool, which finds and loads tool definitions on demand, lists the following as supported.

| Family | Model IDs |
|---|---|
| Opus | `claude-opus-5-6`, `claude-opus-5-5`, `claude-opus-5`, `claude-opus-4-8`, `claude-opus-4-7`, `claude-opus-4-6`, `claude-opus-4-5-20251101` |
| Sonnet | `claude-sonnet-5-6`, `claude-sonnet-5-5`, `claude-sonnet-5`, `claude-sonnet-4-6` |

That makes seven Opus models and four Sonnet models, each able to use either the regex or the BM25 variant.